When people in the Model Context Protocol (MCP) project need to know whether an outcome qualifies as a project decision, whose ratification it requires, or how to capture it, the definitions come from one group. Those rules cover three places: meeting notes, GitHub Discussions, and the record of SEPs (the project's change proposals). Setting them is in scope for the Governance Working Group, under the heading Decision Recording.